**I tried `?page=2` to get the second batch of external keys from the Claude API. Isn't `page` a page number?**

No. On the beta List External Keys endpoint of the Claude API (`GET /v1/organizations/external_keys`), the optional `page` query parameter is a string that holds an opaque cursor. Opaque means that you don't build or interpret the value yourself. You copy it from the `next_page` field of the previous response.

Make the first request without `page`, read `next_page`, and send that value on the next request. Here `$NEXT_PAGE` holds the cursor:

```bash
curl "https://api.anthropic.com/v1/organizations/external_keys?page=$NEXT_PAGE" \
    -H 'anthropic-version: 2026-10-21' \
    -H "Authorization: Bearer $ANTHROPIC_API_KEY"
```

Repeat with each new cursor. When `next_page` is null, there are no more results and you can stop.